**Preparing Claude Code settings for a move from Enterprise to Team**

Different Claude Code settings for different groups of members are possible only on Enterprise, so per-group setups need attention ahead of a plan change. Before leaving Enterprise, put whatever settings members need into the organization-wide configuration on claude.ai, and afterward switch to organization-wide mode so that everyone receives it. This order matches how the destination plan works: every user gets the same server-managed settings, with no group configurations, on a Team plan.